Marta maintains a booking service for a chain of climbing gyms. Its dependency file has held the Anthropic Python SDK at version 0.125.0 for months, and an automated bot now proposes a jump to the 1.x line. She wants to know whether she can merge it like any routine bump.

She should review it first. Version 1.0.0 of the Anthropic Python SDK (`anthropic-sdk-python`), released on 2026-08-20, was marked as a breaking release. It upgraded the client to httpx2 and brought some minor breaking changes along with that upgrade. The details are in the migration guide in the SDK's repository.

Any move from a 0.x version to 1.0.0 or later crosses this release. Marta reads the migration guide, compares each listed change with her booking code, runs her tests against the new version, and merges the update afterwards.